Under **Only selected roles**, Claude Enterprise Inference hooks narrow what your AI security server inspects in three ways. Requests that have no member behind them, including those made with API keys and Claude Tag conversations in Slack, aren't inspected. If none of the members set to **Custom roles** is assigned a selected role, no member is inspected at all. A custom role with **Capability access** of **All capabilities** or **All generally available** is treated like any other role and counts only when you select it.